**Long quotes in every response, then replayed each turn. Am I charged twice?**

*Finance asked me about this. Our Claude chatbot returns big `cited_text` strings, and we send the history back on every turn.*

Those strings aren't counted in either direction. In the Claude API, `cited_text` is a convenience field holding the quoted passage. It doesn't count toward output tokens, and it doesn't count toward input tokens when passed back in subsequent turns. Internally, the model writes citations in a standardized format that is then parsed into cited text and document location indices, which makes the feature very efficient on output tokens.

The overhead to report is on the input side: enabling citations adds slightly to input tokens because of system prompt additions and document chunking.